**Q: We're moving our Claude workload from the direct API to Google Cloud. Do we lose SDK-side refusal fallback?**

A: No. Client-side refusal fallback is available on Claude Models on Google Cloud in both variants, Anthropic managed and Google managed. It's in beta there, the same status it has on the Claude API. The full platform list, all beta:

- Claude API
- Amazon Bedrock
- Amazon Bedrock (bedrock-runtime)
- Claude Platform on AWS
- Claude Models on Google Cloud (Anthropic managed)
- Claude Models on Google Cloud (Google managed)
- Microsoft Foundry

One SDK gap concerns other platforms: the PHP clients for Amazon Bedrock (`bedrock-mantle`) and Microsoft Foundry have no beta namespace, so the retry there is yours to write.